**Empty dates on a tunnel certificate record**

Farid's reminder tool at a travel agency crashes while reading the record of a CA certificate he just registered for an MCP tunnel. His date parser received an empty value.

The record is the Claude Admin API's `BetaOrganizationTunnelCertificate` object, which has three RFC 3339 datetime fields. `created_at` says when the certificate was registered and is always a string. `archived_at` is `null` if the certificate is not archived, and `expires_at` is `null` if it does not expire. A Python check on the parsed JSON fixes the crash:

```python
if cert["expires_at"] is not None:
    print("expires", cert["expires_at"])
if cert["archived_at"] is None:
    print("not archived")
```

The object comes from the beta endpoint `POST /v1/organizations/tunnels/{tunnel_id}/certificates`, which is deprecated, superseded by `/v1/tunnels` on the Claude API, and due for removal after a migration window.